A grant is the prerequisite for enabling a program in the Claude Console. Grants show up only after Anthropic has issued one to the organization, so the organization must already hold one before an Admin can give workspaces access. An organization without a grant can go to Anthropic's Verification Portal to see which programs are available and apply for a specific one.